The head of engineering at a small fintech startup wants Claude Desktop's coding work to happen on the team's development servers, not on laptops and not on whatever machine someone can log in to. So far she has relied on a note in the onboarding wiki.

Claude Code's managed settings offer two keys that control where Claude Desktop runs Claude Code sessions for users who sign in with a Claude account. An admin deploys one or both to each user's computer:

- `sshHostAllowlist` limits SSH sessions, which run Claude Code on a remote machine, to approved hosts.
- `disableDesktopLocalSessions` turns off local sessions, which run on the user's own computer. It requires Claude Desktop v1.37937.0 or later.

Her goal needs both:

```json
{
  "disableDesktopLocalSessions": true,
  "sshHostAllowlist": ["dev.example.com"]
}
```

Neither key restricts the Claude Code CLI.